Priya writes grant applications for a small charity and uses Claude Code on her Claude Pro subscription to tidy up budget spreadsheets. A friend told her that Opus handles long documents well, so she selected it, and Claude Code answered:

```text
Claude Opus is not available with the Claude Pro plan. If you have updated your subscription plan recently, run /logout and /login for the plan to take effect.
```

Nothing is broken on her laptop. The message means that her active subscription plan does not include the model she selected. Priya has not changed her plan, so the fix is to run `/model` inside Claude Code and select a model that her plan includes. To check which models come with each plan before choosing, she can open claude.com/pricing, which lists them.